**Q: Our integration has always keyed chats on `organization_id`. Is that still the field to use for which org a chat belongs to?**

That field is deprecated. In the response of the Get chat messages endpoint of Anthropic's Compliance API (`GET /v1/compliance/apps/chats/{claude_chat_id}/messages`), `organization_id` carries the deprecation mark. The response also includes `organization_uuid`, the UUID of the organization that the chat belongs to, and that field is not deprecated. Both can appear together, in different formats:

```json
"organization_id": "org_abc123",
"organization_uuid": "abcdef01-2345-6789-abcd-ef0123456789"
```

Read `organization_uuid` in new code. The two values differ, so records stored under an ID such as `org_abc123` won't match the UUID directly.